**I called `WithOptions` for a conversation ID, then kept using `client`. Is that wrong?**

*We trace Claude calls with OpenTelemetry in C#. I figured that `WithOptions` changes the client in place, so I ignored its return value.*

Keep the return value, because the conversation's calls go through it. In the Anthropic C# SDK, `WithOptions` gives you a derived client, and the tracing conversation ID is the `ConversationId` of the `OpenTelemetryRequest` option that you apply there:

```csharp
var conversation = client.WithOptions(options => options with
{
    OpenTelemetryRequest = new() { ConversationId = "conv_42" },
});
var message = await conversation.Messages.Create(parameters);
```

The request is sent with `conversation.Messages.Create`, not `client.Messages.Create`. Make each call that belongs to `conv_42` on `conversation`. Note the option name as well: the ID goes in `OpenTelemetryRequest`, which is separate from the client-level `OpenTelemetry` property.